Retrieval augmented generation, known as RAG, fetches information from an external knowledge base at runtime and passes it to a language model. Three kinds of task benefit from it in particular: those needing up-to-date information, those needing domain-specific knowledge, and those needing explicit citation of sources. Its results carry a dependency. RAG is only as effective as the quality and relevance of the knowledge base allow, and the quality and relevance of the material actually retrieved for a query matter as well.